The MCP Tool Annotations Interest Group, chartered on 2026-04-20, has the future of the annotation model in its scope. It explores whether three kinds of extension are worth adding to the Model Context Protocol (MCP): runtime annotations, tool response annotations, and structural changes to the annotation system. Runtime annotations are annotations that change between invocations. The charter treats all three as possibilities to examine, not as decided additions.